**We're upgrading our product to the 5-series models next quarter and want our customers covered by Enterprise Frontier Safeguards. Which ones can we pick on the Claude API?**

Ten 5.x models are supported for Enterprise Frontier Safeguards (EFS) on customer traffic there, in beta on the Messages API:

- Claude Fable 5.2, 5.1 and 5
- Claude Opus 5.6, 5.5 and 5
- Claude Sonnet 5.6, 5.5 and 5
- Claude Haiku 5.5

Claude Models on Google Cloud (Anthropic managed) has the identical ten. Don't carry this list over to Amazon Bedrock (bedrock-runtime) or Claude Models on Google Cloud (Google managed), where only the three Fable models are named. Offering EFS to customers also requires Anthropic's approval of your company.